A tutoring company's web developer wants each lesson to happen on the company's own site. The call itself should be an ordinary Zoom meeting, but the screen around it should look like the company's product. She wonders whether anyone has written down how to approach this.

Anthropic's GitHub repository anthropics/knowledge-work-plugins contains a partner-built Zoom plugin, a Claude plugin for planning, building and debugging Zoom integrations. Among its use-case guides is one titled "Custom Meeting UI (Web)", found at `partner-built/zoom-plugin/skills/general/use-cases/custom-meeting-ui-web.md`. Its stated subject matches her goal: "Build a custom video user interface around a real Zoom meeting in a web application." The guide names the skill to follow, explains which Zoom SDK fits, sketches a minimal architecture and flow, gives example JavaScript, and lists common failure points.